A federation rule for the Claude API can check a Google Kubernetes Engine (GKE) workload's project ID, zone or instance name when the identity token carries those values. The claims that hold them are `google.compute_engine.project_id`, `google.compute_engine.zone` and `google.compute_engine.instance_name`. A pod using GKE Workload Identity gets all three in its Google-signed token by asking the metadata server for the full format, which means ending the request with `format=full`:

```text
GET http://metadata.google.internal/computeMetadata/v1/instance/service-accounts/default/identity?audience=https://api.anthropic.com&format=full
Metadata-Flavor: Google
```